**Q: Brand Voice plugin, discover-brand ranking: is it right that guidance counts for more when several documents agree on it?**

Yes. In the discover-brand skill of Tribe AI's Brand Voice plugin for Claude Cowork, that idea is the fifth ranking factor, Cross-Source Consistency, weighted at 10%. Elements corroborated across multiple sources rank higher. An element that appears in 3 or more independent sources scores 1.0, one found in 2 independent sources scores 0.7, and one found in 1 source only scores 0.4. The lowest score, 0.1, goes to an element that another source contradicts, so being contradicted costs more than standing alone. At 10%, this factor has the smallest weight of the five.